# Worked example: a hiring system and an outdated footprint

A user of the AI Governance plugin in Anthropic's claude-for-legal repository starts an AI impact assessment with the `aia-generation` skill:

```
/ai-governance-legal:aia-generation "AI résumé screening for HR"
```

During intake, the skill has Claude establish whether the screening output triggers an action by itself or goes to a person who decides, how frequently a reviewer changes the result, whether affected people have a route to appeal or correction, and which named owner answers for the outputs.

Step 3, regulatory classification, opens with a "footprint freshness" pre-check. The `## Regulatory footprint` is the list of regimes captured at cold-start, the plugin's first-run interview, and it reflects the company's posture at that moment. Claude is told to compare the affected population and decision type from intake against that list.

Take the failure case that the skill describes. The footprint names the EU AI Act, GDPR and NYC Local Law 144, while the hiring system is being deployed into Illinois and Colorado. Neither state has an entry. Working through the list as written would, by the skill's account, silently miss Illinois AIVIA, the Colorado AI Act deployer obligations, and the BIPA implications of any biometric component.

Because the footprint does not contemplate this use case, the instruction is to re-derive the applicable regimes from the company's operating jurisdictions and the decision type. Any regime that surfaces and is absent from the footprint gets flagged in the recommendation section with its authority cited, along with a recommendation to update the footprint. The skill gives the same treatment to a footprint that was set before a relevant regime existed or took effect.